**Q: Users on our Claude Desktop on 3P deployment keep getting asked to log in to Google again every couple of hours. Is the app broken?**

Most likely it is your session policy. If your Google Workspace or Cloud Identity organization enforces a Google Cloud session length of a few hours or less, the refresh token stored by the in-app Google sign-in for Google Cloud's Agent Platform is subject to it, and users are prompted again whenever that token expires. The setting is in the Google Admin console under **Security > Google Cloud session control**. With a short session policy, either mark your OAuth client as a trusted app exempt from reauthentication, or switch to a service-account key, Workforce Identity sign-in or the gateway provider.